The Zoom plugin's enterprise app deployment guide, part of `partner-built/zoom-plugin` in Anthropic's knowledge-work-plugins GitHub repository, has a list headed "Common Fix Patterns" for trouble with company-wide Zoom app rollouts. One pattern is to ensure that the app is configured for the right audience and install flow. Another concerns scopes: the ones the app requires must be approved, and if the scopes changed, users need to have re-consented.